# The two eval report builders in the claude-api skill

An eval of a Claude-powered app ends in a report, and the claude-api skill provides two programs in `shared/evals/report/` that produce it, so an HTML index is never written by hand. Both take the flow directory, `.claude/hillclimb/<flow>/`, where the eval's results live, and both write the same `trajectory/scores.tsv`. They differ in how much they display and in whether they are on disk.

| | `build-report.mjs` | `build-report-lite.mjs` |
|---|---|---|
| Availability | Usually absent: neither it nor its `lib/` is extracted with the skill | Always extracted with the skill |
| Per-case table | Sortable, every metric's score plus side-channel columns | Sortable, primary metric per variant, split, tags, prompt |
| Transcripts | Click-through, with rendered tool calls and attachments | Not inlined; one link per trace file |
| Charts | Trend charts | None |

The full viewer also shows per-round diffs. The lite builder emits one static `report.html` that includes a summary for each variant.

Selection depends on what the skill directory contains: the full builder when it is there, the lite one otherwise.

```bash
R="<base directory>/shared/evals/report"
B="$R/build-report.mjs"; [ -f "$B" ] || B="$R/build-report-lite.mjs"
node "$B" .claude/hillclimb/<flow>/
```

Here `<base directory>` is the "Base directory for this skill" shown when the skill loads, and `bun` can replace `node`. The base directory is written out in full because the script paths are relative to the skill while the flow path is relative to the project. Changing into the skill directory with `cd` would break the flow path.